**Code review: forward proxy and egress values for a Claude Enterprise MCP tunnel**

An engineer submitted this Helm `values.yaml` change for a network with a forward proxy at `10.20.0.15`, port 3128. The tunnel routes to a `docs-mcp` server in the `docs` namespace and to a search server at `10.0.12.7:9000`.

```yaml
tunnel:
  client:
    extraEnv:
      - {name: HTTPS_PROXY, value: "http://svc:secret@proxy.example.corp:3128"}
networkPolicy:
  egress:
    enabled: true
    mcpServers:
      - {labels: {app: docs-mcp}, namespace: docs, port: 8080}
```

**Password in the address.** Remove `svc:secret@`. This string is saved in the pod spec and in the Helm history. Ask instead for a forward proxy rule that lets the stack through with no credentials.

**Setup component left out.** The same entry is also needed under `setup.extraEnv`.

**No `anthropic` entry.** The chart's egress policy is optional, and `networkPolicy` should be omitted when it isn't used. This change enables it, so with a forward proxy `networkPolicy.egress.anthropic` needs that proxy's IP ranges and port.

**Incomplete server list.** Add the search server in the `cidr` form. Any MCP server in the release's own namespace has to be listed as well, because the first `mcpServers` entry ends the default rule that allows pods there.

Revised values, merged into existing keys such as `tunnel`:

```yaml
setup:
  extraEnv:
    - {name: HTTPS_PROXY, value: "http://proxy.example.corp:3128"}
tunnel:
  client:
    extraEnv:
      - {name: HTTPS_PROXY, value: "http://proxy.example.corp:3128"}
networkPolicy:
  egress:
    enabled: true
    anthropic: {port: 3128, cidrs: [10.20.0.15/32]}
    mcpServers:
      - {labels: {app: docs-mcp}, namespace: docs, port: 8080}
      - {cidr: 10.0.12.7/32, port: 9000}
```